# Five beliefs about CMEK that need correcting

Customer-managed encryption keys (CMEK) let a customer encrypt stored data under its own key. Several plausible assumptions about the feature turn out to be wrong.

**"CMEK and zero data retention (ZDR) never go together."** The answer varies by product. On Claude Enterprise, one organization can use CMEK and Claude Code ZDR at once. The conflict is narrower: a single Claude Platform workspace can't hold both CMEK and legacy zero data retention (Legacy ZDR).

**"We can try a key and switch retention off afterward."** A Claude Platform workspace with a key keeps retention on. Returning to non-retaining behavior takes a new workspace, with traffic moved over to it.

**"Revoking the key makes everything unreadable."** Safety screening metadata survives revocation in readable form. Anthropic holds it under Anthropic-managed encryption, so the customer's key was never what protected it.

**"That metadata must include our conversations."** It doesn't. The records come from Anthropic's automated safety scans, and pattern identifiers and match indicators are examples of what they hold.

**"Contract violations have no bearing on encryption."** A violation of Section D.4 of Anthropic's Commercial Terms of Service, or of equivalent terms in another applicable agreement between the customer and Anthropic, is one of three narrow cases in which Anthropic may preserve specific records under its own encryption. The other two are a legal requirement to retain records and exigent risk of serious harm. Apart from CSAM screening, preservation needs a human reviewer's explicit decision and follows Anthropic's retention policy for commercial data. Each instance produces a Compliance API Activity Feed event with a reason code that conveys the purpose.